**Q: Our security standard just got revised. Can any engineer quietly tweak the matching Claude Code skill, and how would we even know it's being used?**

Update the skill whenever the policy changes, but don't do it quietly. The policy owner, the named person responsible for the standard, should sign off on the change, reviewing edits to the skill the same way code is reviewed. That review matters because a SKILL.md whose text has drifted from the official policy is one reason review findings keep appearing. For visibility into use, skill invocations are logged in session traces. Bear in mind that an invoked skill is still an advisory control, so nothing forces the session to comply with it.